**Streams through Claude apps gateway cut off after a quiet period**

A streaming response that ends mid-stream after a pause usually means the AWS load balancer closed an idle connection, which an ALB does after 60 seconds by default. This affects Claude apps gateway versions before v2.1.229 with an Amazon Bedrock or Claude Platform on AWS upstream, because they stay silent for as long as the upstream does, for example while extended thinking is under way. One remedy is to move to gateway v2.1.229 or newer. The other is to raise `idle_timeout.timeout_seconds` to `3600`, using the `load-balancer-attributes` Ingress annotation on EKS or `modify-load-balancer-attributes`.